"NO ORPHANED SECTIONS" is a rule in the initiating-coverage report template of Anthropic's financial-services repository. It means that an equity research initiation report should never show a section header alone, or a single chart or table on its own page. Elements are always combined. As an example, the template says not to put "Financial Snapshot" on page 6 by itself and to integrate it with the surrounding content.